**Bug report: half a sentence stays on screen after an interrupt (Claude Managed Agents, Python)**

*Symptom.* An app renders live previews, the incremental text sent on a Managed Agents stream during generation. When a user sends `user.interrupt`, partial text remains displayed as though the agent were still writing.

*Cause.* The handler closed a preview only on the buffered `agent.message`. A normal turn has a fixed order: `session.status_running`, `span.model_request_start`, `event_start`, any number of `event_delta` events, the buffered `agent.message`, and finally `span.model_request_end`. An interrupted or failed turn may never deliver the buffered event, but `span.model_request_end` still arrives.

*Fix.* Close every unreconciled preview on that event. Here `event` is a parsed JSON event, and `ui` is the app's own display object:

```python
previews = {}  # event id -> {index: text}

def handle(event, ui):
    kind = event["type"]
    if kind == "event_start":
        previews[event["event"]["id"]] = {}
    elif kind == "event_delta":
        parts = previews[event["event_id"]]
        i = event["delta"]["index"]
        parts[i] = parts.get(i, "") + event["delta"]["content"]["text"]
        ui.show_draft(event["event_id"], i, parts[i])
    elif kind == "agent.message":
        previews.pop(event["id"], None)
        ui.show_final(event["id"], event["content"])
    elif kind == "span.model_request_end":
        for event_id in previews:
            ui.close_draft(event_id)
        previews.clear()
```

*Why the lookups work.* Preview events have no `id` or `processed_at` of their own. They carry only the `id` of the event that they preview, so `event_start.event.id`, each `event_delta.event_id` and the buffered event's `id` always hold the same value.

*What the handler keeps.* The buffer is scratch space keyed by event id and index. On `agent.message` the accumulated text is discarded and the message's content is rendered, because the buffered event is the authoritative record.